Between one and four questions go into a single tool call, and each of those questions carries between two and four options. These are the recommended sizes when a Claude Code slash command gathers input with AskUserQuestion, a tool that presents questions with selectable answers. The ranges, written as "2-4 options per question, 1-4 questions per call", come from `interactive-commands.md`, a reference in the command-development skill of the plugin-dev plugin in the anthropics/claude-plugins-official repository.